After a repository rename, Chen's automated test job stops getting access to Anthropic. He suspects that the conditions checked against the job's outside identity still describe the old setup, and he wants to read them directly.

Those conditions belong to a Claude API federation rule, which binds an external OIDC identity to Anthropic, evaluates match conditions, and mints an OAuth access token for the resolved target. Chen fetches the rule from the beta endpoint `GET /v1/organizations/federation_rules/{federation_rule_id}` and looks at `match`. In the example response, with placeholder values, it reads:

```json
"match": {
  "audience": "audience",
  "claims": {
    "foo": "string"
  },
  "condition": "condition",
  "subject_prefix": "subject_prefix"
}
```

Four entries appear: `audience`, `claims` (a map of string values), `condition` and `subject_prefix`. The request itself needs an OAuth access token with the `org:admin` scope, as the endpoint does not accept Admin API keys.